**A 4XX status with no type of its own**

Some client-error statuses have a dedicated type in the Claude API, such as `not_found_error` for 404 or `conflict_error` for 409. Other 4XX statuses have none, and for those the API might fall back on the type it uses for requests with bad format or content. That type is `invalid_request_error`, and its usual status is 400. When its message names a problem with what you sent, correct that part of the request.